# Why a hill-climb scores two splits

An eval for a Claude-powered app is divided into two splits before iterative improvement begins under `/claude-api hillclimb`. The train split holds the cases whose transcripts an analyzer reads when it proposes a change. The test split holds cases used for scoring, and the final result is the test delta against the starting point. Comparing how the two splits move decides the fate of each round's change.

**Train rises, test does not.** The change was fitted to the particular cases the analyzer read, which is overfitting. It is reverted, and the next round attacks the problem from a different angle.

**Train regresses as well.** The change is reverted before the next round begins, so that no later edit is stacked on top of it.

**Train falls, test rises.** This outcome is tempting to accept, because test is the number that matters. When each case has been run only a few times (a low rep count), it is treated as noise. The change stays only if a second run shows the same pattern.

**Two rounds tie.** The later round is preferred.

More repetitions are the remedy when a variant's interval is too wide to judge. They are appended to the variant's existing `results.jsonl`, and the baseline receives extra reps too so that the comparison remains fair. Rebuilding the report then recomputes the figures from whichever rows are present. A new round directory is not required for this.